The coordinator of a community garden is browsing Claude's marketplace for a way to lay out next season's ideas visually, keep them somewhere, and pass them to volunteers. He comes across a name he does not recognize and wonders what the product is and how long it has existed.

The product is MindMeister, and its marketplace listing answers both questions in the company's own words. MindMeister calls itself "the refreshingly simple mind map tool to explore ideas and visualize information." It sums up what happens to those ideas as "Map them, store them, share them", which matches the coordinator's three needs of drawing, keeping and distributing the plan. MindMeister also says that it has been "trusted by millions since 2007." The simplicity, the audience size and the date are all MindMeister's claims about itself as they appear on the listing.